Some fallback errors come from the SDK itself, with no request ever going out to Claude. One such case arises when a request asks for the same job to be done twice: the client already retries refusals through the beta client-side fallback middleware, and the request also carries a parameter that duplicates that work. The SDK stops before sending and says the parameter isn't supported with the middleware. The parameter it names is `fallbacks`, and a request can use only one of the two mechanisms.